**`REFRESH_MARGIN_SECONDS = 600`**

This Python constant sets the refresh margin in Anthropic's full Linked billing refresh sample (Claude Platform OAuth, beta):

```python
REFRESH_MARGIN_SECONDS = 600
```

The sample refreshes a customer's tokens once the access token has less than 10 minutes left. That puts a requirement on your scheduling: call the refresh function, `refresh_connection()`, for each customer more often than every 10 minutes. Only then is it sure to run at least once inside the margin.